**A count that never passes sixteen**

A mining company's analyst tallies classifications on joint-venture reports uploaded to Claude Enterprise and wonders why the per-file count tops out at 16, and whether zero means "unclassified."

The tally reads `purview_sensitivity_labels` from the Compliance API, which shows Microsoft Purview sensitivity labels in beta. Its `type` says whether Anthropic read the labels: `found`, `unreadable`, `not_applicable`, or `not_checked`. Any other `type` should be handled as `not_checked`. Only `found` means the labels are listed in `labels`, and that list stops at 16 entries and can be incomplete or empty.

```python
KNOWN = {"found", "unreadable", "not_applicable", "not_checked"}

def label_count(field):
    if field is None:
        return "no_answer", None
    kind = field["type"] if field["type"] in KNOWN else "not_checked"
    if kind != "found":
        return kind, None
    return kind, len(field["labels"])
```

The number is what Anthropic found, which may be fewer labels than the file has.